# How to inspect your changes in the Claude Code diff dialog

These steps apply to Claude Code's classic renderer, where `/diff` opens the diff dialog. Under fullscreen rendering, the same command opens a diff panel beside the conversation instead.

1. **Run `/diff`.** A bordered block appears above the prompt. Every changed file is listed with the number of lines added and removed. The baseline is `HEAD`, unless you picked another comparison in the diff panel for this repository, in which case your last choice there applies.
2. **Select a file.** Move through the list with Up and Down.
3. **Read its diff.** Press Enter to open the selected file, then scroll with Up and Down, or with PageUp and PageDown.
4. **Narrow the view to one turn.** After Claude has edited files, a `source` picker sits above the list. It holds a turn view for each of your prompts that led to file edits, labeled `T1`, `T2`, and so on. Press Tab to reach the picker, choose an entry with Up and Down, and confirm with Enter. A turn view contains that turn's edits and nothing else. Choose `Current` to see the working tree again.
5. **Hand a diff to Claude.** With `Current` selected, open the file's diff and press Tab until the `ask` button is highlighted. Pressing Enter attaches that file's diff to your next prompt.
6. **Leave.** Esc steps back from a file's diff to the list, and Esc on the list closes the dialog.

Turn views are built from Claude's file edits, not from git. A change that Claude made through a shell command therefore shows up only under `Current`.